**Q: I assumed one skill can only work with one connected service, so a workflow touching three services needs three skills. True?**

No. Pattern 2 in Anthropic's "The Complete Guide to Building Skills for Claude," multi-MCP coordination, is meant for workflows that span multiple services. An MCP here is the connection through which Claude calls one service's tools, and the pattern coordinates several of them within one workflow.

The guide names four key techniques: clear phase separation, data passing between MCPs, validation before moving to the next phase, and centralized error handling. Its sample design-to-development handoff uses four services in turn (Figma, Drive, Linear and Slack), and shows data passing when links generated in Drive are attached to tasks in Linear.